**My tool produces a JPEG. Does it need its own user message after the result?**

*I believed that tool results couldn't hold images.*

They can. In the Claude API, the `content` of a `tool_result` block may be a list of content blocks, and `image` is one of the accepted types. Base64-encode the JPEG and place it in that list, next to any text:

```json
{
  "role": "user",
  "content": [
    {
      "type": "tool_result",
      "tool_use_id": "toolu_01A09q90qw90lq917835lq9",
      "content": [
        { "type": "text", "text": "15 degrees" },
        {
          "type": "image",
          "source": {
            "type": "base64",
            "media_type": "image/jpeg",
            "data": "/9j/4AAQSkZJRg..."
          }
        }
      ]
    }
  ]
}
```

The `source` object states the encoding (`base64`), the media type and the data itself, shortened here. The `tool_use_id` is the `id` of the call being answered.